**Q: Wouldn't the main Claude Code session pick better fixes if it skimmed a few failing transcripts itself?**

It shouldn't read them. When hill-climbing a Claude-powered app against an eval, the outer session that runs the loop sees only scores when choosing changes. Reading transcripts is left to the analyzer, a subagent that is given train-split data only and proposes the change.

That separation is the data-isolation guarantee. The test set is held out: scored every round but never opened. Because the thing proposing changes never sees anything but train data, nothing from the test cases can leak into a proposed change, and the test-set delta versus the baseline remains the number that counts.